**The DataCamp Plugin for Claude and Its Open Catalog**

DataCamp is one of the plugins listed in the Claude marketplace, at claude.com/marketplace/plugins/datacamp. Its one-line description reads "DataCamp catalog and team admin for your AI assistant," which names the plugin's two halves: the learning catalog and the administration of teams. The catalog half is the part that works with no sign-in.

According to the marketplace listing, the plugin gives an AI assistant direct access to DataCamp's full catalog, which covers four kinds of material: courses, tutorials, projects, and exercises. The listing describes three ways to reach that material. A user can search by keyword, look up any course or exercise by its ID, or retrieve summaries on demand. None of the three requires signing in.

The plugin exposes its functions as named tools, and several of them are named for a type of content. The two types that the listing says can be looked up by ID have matching tool names, `get_course` and `get_exercise`. Five more content lookup tools are named for other formats:

- `get_blog`
- `get_certification`
- `get_cheat_sheet`
- `get_code_along`
- `get_competition`

These names share a pattern, with `get_` followed by a content type in the singular. Multi-word types keep their underscores, as in `get_cheat_sheet` and `get_code_along`. The tool names therefore refer to blogs, certifications, cheat sheets, code-alongs, and competitions in addition to the courses and exercises named in the catalog description.